To find a chart or other file that Claude saved to its output directory while using the Claude API's code execution tool, look for its ID in the tool result. The `file_id` values sit in the `content` list of a `bash_code_execution_result`, which is nested as the `content` of a `bash_code_execution_tool_result` block. Given a Messages API `response` in the Python SDK, this loop checks both types:

```python
file_ids = []
for item in response.content:
    if item.type == "bash_code_execution_tool_result":
        result = item.content
        if result.type == "bash_code_execution_result":
            for output_block in result.content:
                file_ids.append(output_block.file_id)
```